**Q: A placeholder rate is a guess, and so is a typical shop rate. Why does Claude for Manufacturing price on one and refuse the other?**

The plugin's `secret-config.md` draws the line at who supplied the figure. A placeholder was recorded by the plant at onboarding with a stated assumption, such as "assumed from last year's budget"; it is the plant's own best guess, and the plant has seen it. A "typical Midwest shop rate" the model reaches for, or a figure looked up anywhere, is nobody's number, so the skills refuse it. Of the two kinds, only the plant's placeholder prices anything, and it carries the label "placeholder rate — not confirmed".